A DevOps engineer is writing an onboarding note for colleagues who will connect their coding assistants to the team's test results. She wants to end it with where to read more and whom to contact when stuck.

TestDino publishes these addresses in the TestDino Plugins README. The general documentation is at docs.testdino.com. The remote MCP guide, for the hosted MCP server that connects AI agents to TestDino test data, is at docs.testdino.com/mcp/remote, which makes it the closest match for her colleagues' task. Support is by email at support@testdino.com. She lists the remote MCP guide first, the main docs second and the support address last, and adds app.testdino.com as the address of the product itself.